A team lead at a logistics company had asked her staff to work through several Claude Academy courses, and a month later she wanted to see how far each person had gotten without messaging everyone individually. An engineer on her team pointed her to the List Academy Enrollments endpoint in the Claude API:

```
GET /v1/organizations/academy/enrollments
```

This call lists the Academy Enrollments of the organization's members. It fits her question because each Academy Enrollment shows a single member's progress in a single Claude Academy course. The path begins with `/v1/organizations`, continues with `academy`, and ends in `enrollments`, and the HTTP method is GET. By reading through the listed enrollments, the engineer could report to her, member by member and course by course, where people stood.